The `traceparent` header links a Claude API request to an OpenTelemetry trace, and API spans cannot join the trace if it is missing. In the Anthropic Go SDK, sending it is conditional: a propagator, the component that puts trace context into request headers, must be registered. OpenTelemetry for Go has no default propagator, which leaves the registration to the application.

```go
otel.SetTextMapPropagator(propagation.TraceContext{})
```